**`updated_at` and its SDK spellings**

`updated_at` on a Claude Academy enrollment in the Admin API appears as `UpdatedAt` in C# and Go, `updatedAt()` in Java and `updatedAt` in PHP. Its value is the latest of three moments: Claude Academy recording the enrollment, the last change to its status or badge, and the member moving it to your organization. It doesn't measure activity, because working through lessons leaves it unchanged unless the status changes.